A game studio wants its bug-triage agent to work inside the studio's own slim container image, which holds its build tools and little else. The engineer needs to know what to install so that sessions run on their self-hosted Claude Managed Agents server.

A custom sandbox image, the image in which a session's worker runs the agent's tools, needs four packages: Git 2.38 or later, `curl`, `jq`, and ripgrep. Ripgrep is there because the worker's `grep` tool searches with it.

The studio deploys on Kubernetes, so one more package applies: an `nc` that supports `-z`, `-w`, and IPv6. The sandbox's startup checks use it. Packages are only part of the list, as the image also needs shell settings (`histchars`, `HISTFILE`, `INPUTRC`, `TERMINFO`) and two scripts from the release archive, `with-repositories.sh` and `with-egress.sh`.